**How many times does each plugin eval case run?**

Three times per arm is the fallback repeat count when Claude Code (v2.1.269 or later) evaluates a plugin with `claude plugin eval`, where the arms are the with-plugin run and, if enabled, the baseline without the plugin. A case can set its own count through its `runs` value, which takes the place of the 3. To set the count for the invocation from the command line instead, pass `--runs <n>`, which gives the number of runs per case per arm.